**Q: How many Claude models on Amazon Bedrock's Messages API let me change effort partway through a conversation? I figured it matched the Claude API.**

It doesn't match. On Amazon Bedrock, counted separately from Amazon Bedrock (`bedrock-runtime`), the Messages API offers per-message effort in beta on just three models: Claude Fable 5.1, Claude Mythos 5.1 and Claude Opus 5.5. The Claude API supports ten. Per-message effort means adding a `role: "system"` message with empty `content` and a new `output_config.effort`, so later turns use a different level while the cached prefix still matches. It needs the beta value `mid-conversation-output-config-2026-07-01`. Amazon Bedrock (`bedrock-runtime`) has its own list of six models, so confirm which of the two Bedrock options your code calls before you choose a model.